**CRED and the case for agentic coding in financial services**

CRED is a fintech platform with more than 15 million users across India. Its customers use it to manage credit cards, track credit scores and monitor financial activity, and they earn rewards for paying on time. Anthropic's customer story on CRED describes how the company came to use Claude, Anthropic's family of models, in its engineering work.

The starting problem had two sides. CRED's engineering team needed development cycles to move faster, and it also had to maintain the high quality standards that are essential for financial services. The company therefore looked for an agentic coding solution, meaning a tool to which developers can delegate coding tasks. It wanted that solution to streamline processes across the entire software development lifecycle, from solution discovery and design through implementation and testing.

The CRED team framed this as a change to how work is organized. Its approach to AI, in the team's words, was "to rethink our core workflows to create a flywheel of faster research and decision-making cycles, driving higher-quality execution." The statement ties speed in research and decisions to quality in execution, the same two concerns that started the search.

CRED ran an evaluation process and selected Claude models over alternatives. The reason that the team gave was coding ability: "We chose Anthropic's Claude models for their performance in programming-related tasks."